After a cron trigger fires in the Claude Managed Agents beta, there is either a new session to watch or a rejection to explain. The deployment run, the `drun_` record of that trigger attempt, settles which one. A rejected attempt looks like this excerpt:

```json
{
  "session_id": null,
  "error": { "type": "environment_archived_error", "message": "environment `env_01abc` is archived" }
}
```

The reason session creation was refused is in the `type` of `error`. When the attempt worked, take the created session's ID and track it as usual with the event stream or webhooks; the run carries that ID in `session_id`.